The `thinking` parameter of a Claude API request can be left out on Opus 5+ and Sonnet 5+ models, and the result is adaptive thinking, the mode otherwise selected with `thinking: {type: "adaptive"}`. This TypeScript SDK request to Claude Opus 5.6 sets no `thinking` field and therefore runs with adaptive thinking.

```typescript
const stream = client.messages.stream({
  model: "claude-opus-5-6",
  max_tokens: 64000,
  messages: [{ role: "user", content: "Analyze this problem" }],
});
```